Rockhopper MCP, listed in the Claude marketplace, links a team's governed spreadsheets, presentations and documents to an AI assistant. Once connected, the assistant can pull three things about a critical file while the user is working: its latest version, its change history and its approval status. Rockhopper recommends using the connection when the user is already in the middle of a larger piece of work.